Reviewing an agent's run on a travel booking site, Samir spots a gap. The agent opened a screenshot of the login page, and a write marking the search test as passing was then allowed. He wants each test tied to its own proof.

That result follows from how the verify gate in Anthropic's repository anthropics/cwc-long-running-agents is built. The gate is a Claude Code hook that guards the results file, and it tracks evidence at the session level: any screenshot opened unlocks one write to that file.

Per-test evidence tracking is left as an extension for the user to build. The config's README suggests two changes. Samir extends `track-read.sh` to record which test ID each screenshot belongs to, and he has `verify-gate.sh` match on that ID.